**Minimum value of `task_budget.total`**

`task_budget.total` sets the tokens Claude can spend across an agentic loop when using task budgets, a beta feature of the Claude Messages API (header `task-budgets-2026-03-13`). The smallest accepted value is 20,000 tokens, and that minimum is the same on every supported model. Anything smaller returns a 400 error.

```python
# Python: the lowest accepted total
output_config = {
    "task_budget": {"type": "tokens", "total": 20000},
}
```